**How many people can I arrange in a custom gallery order with the Zoom Meeting SDK on Windows, and what if two end up in the same slot?**

The limit is 49 users. The Zoom plugin's advanced video guide for the Windows Meeting SDK, in the anthropics/knowledge-work-plugins repository, gives that maximum for `ISetVideoOrderHelper`, the Windows-only helper that batch-sets the order of videos in gallery view. Positions are 0-based, so position 0 is the first slot. When several users are assigned the same position, only the last assignment takes effect:

```cpp
orderHelper->AddVideoToOrder(presenter1Id, 1);
orderHelper->AddVideoToOrder(presenter2Id, 1);  // this one applies
```

Here `presenter2Id` gets position 1, because it was added to that position last.